**Q: Are the creation and expiry times on a key Unix timestamps? And what does a non-expiring key look like?**

They aren't Unix timestamps. In a Claude API `APIKey` object, `created_at` and `expires_at` are both strings in RFC 3339 datetime format, such as `"2024-10-30T23:58:27.427722Z"`. The first says when the API key was created, and the second says when it expires.

If the key never expires, `expires_at` is `null`. Parse both fields with an RFC 3339 parser, and test `expires_at` for `null` before parsing it; `created_at` is typed as a plain string.